Consider an extractor on Claude Opus 4.1 or 4.5 that prefills the reply, tunes sampling, caps thinking with a budget, and forces a tool call. For Claude Opus 5.6, the prefill and sampling parameters go, an effort level stands in for the budget, and `auto` stands in for the forced call. Any `disabled` thinking type is deleted, and computer use shifts to the toolset with a revised agent loop. Its Messages API output format leaves `output_format` for `output_config.format` (Java, PHP: `outputConfig.format`; C#, Go: `OutputConfig.Format`; Ruby: `output_config.format_`).